**I assumed each elicitation prompt gets its own 90 seconds in Claude Code on the web, same as chat. Is that right?**

No. Elicitation is the Model Context Protocol (MCP) feature through which your remote server asks the person for input, with a form or a link, during a tool call. In Claude Code on the web (claude.ai/code), on specification version 2026-07-28, plan for 60 seconds. That clock starts when the tool call starts, and every request in the call shares it. The 90-second planning figure belongs to Claude chat conversations.

Treat the 60 seconds as a planning number, because Claude can wait longer. Your server should go on accepting an answer, along with its `requestState`, for four minutes or more after it sends the request.